**Q: Building the connection string for a Kubernetes restore of self-hosted Claude Managed Agents. Mine has a password and a certificate path in it. Keep them?**

Remove the password, because the load command prompts for it. Keep the certificate setting, but point its path at a copy of the certificate on the machine where you run the command.

The string itself comes from the server values file. Use `migrate.database.url`, and fall back to `database.url` if that isn't set. It names your `<database>` and `<role>`. One more edit is needed for the load: change the database in the string to `<database>_restored`, the second database that receives the backup, so that `pg_restore` doesn't target your current one.